**Troubleshooting: a Files API download fails**

*Symptom: the download returns a 400 error.* The likely cause is that the file is one you uploaded. The Claude Files API serves content only for files that skills or the code execution tool created. Check the metadata with the Python SDK and look for `"downloadable": true`:

```python
file = client.files.retrieve_metadata(file_id)
print(file)
```

If you meant to fetch Claude's output and passed the ID of your input by mistake, go back to the Messages response that produced the output. The generated file's `file_id` is in its `bash_code_execution_tool_result` content block. Then download and save it:

```python
file_content = client.files.download(file_id)
file_content.write_to_file("downloaded_file.txt")
```

*Symptom: the download returns a 404 error, yet the file still shows up in a list.* Look at `expires_at`, the timestamp at which a file expires. Once that moment passes, `GET /v1/files/{file_id}/content` answers with 404. A Messages request that refers to the same file also fails, and it does so before inference.

The listing is not a contradiction. For up to 30 days after expiry, `GET /v1/files/{file_id}` still returns the metadata with `expires_at` in the past, and list responses still include the file. Code that builds a menu of usable files should therefore compare each `expires_at` with the current time and skip the expired entries. If you want an expired entry gone right away, send `DELETE /v1/files/{file_id}`, which removes its metadata immediately instead of letting the window run out.